`curl -X DELETE` aimed at `https://api.anthropic.com/v1/sessions/$SESSION_ID` deletes that session in Claude Managed Agents. The session is identified by the ID in the path, and the command sends no request body. It does send the common Managed Agents headers, among them `anthropic-beta: managed-agents-2026-04-01`, since the feature is in beta.

```bash
curl -X DELETE https://api.anthropic.com/v1/sessions/$SESSION_ID \
  -H "Content-Type: application/json" \
  -H "x-api-key: $ANTHROPIC_API_KEY" \
  -H "anthropic-version: 2026-10-21" \
  -H "anthropic-beta: managed-agents-2026-04-01"
```